**`left_click_drag` inputs, and what covers the remaining drags**

In `computer_toolset_20260801` on the Claude API, `left_click_drag` presses at `start_coordinate`, drags to `coordinate` and releases, with optional modifier keys in `text`:

```json
"input": {"start_coordinate": [200, 300], "coordinate": [600, 300]}
```

Drags that this member can't express use `left_mouse_down` and `left_mouse_up`. Both take `{}` and press or release the left button wherever the cursor currently sits. The cursor is placed first with `mouse_move`, which takes `coordinate: [x, y]`, moves without clicking, and works for hovering too.